Prompt caching in the Claude API lets a request resume from a stored prompt prefix, and it accepts most block types. Eligible content is tool definitions in `tools`, content blocks in `system`, and blocks in `messages.content`. Inside messages, text, tool use and tool result blocks qualify in both user and assistant turns, while images and documents qualify in user turns. Each can be cached by an explicit `cache_control` mark on the block or by automatic caching, shown here in Python:

```python
response = client.messages.create(
    model="claude-opus-5-6",
    max_tokens=1024,
    cache_control={"type": "ephemeral"},
    system=instructions,
    messages=history,
)
```